A restaurant reservation chat shows a booking form filling in live as Claude decides on the date, time and party size. Sometimes the fields appear one after another; other times nothing shows until everything lands together. The developer suspects a bug.

Both patterns are expected when streaming strict tool calls on the Claude API. A strict tool is one with `strict: true`, which makes Claude's inputs follow its JSON Schema. Its input can arrive one parameter at a time, or all at once when the call ends. Client code should plan for either delivery.

Timing of the block matters as well: the `tool_use` block, which carries the tool's name and input, starts when its first input is ready. The form should render whatever has arrived, and it shouldn't depend on seeing several partial updates before the complete input.